**Design note: workers that return values, and where those values go**

In the Claude Cookbook memory tool tutorial of May 22, 2025, `claude-sonnet-4-6` reviewed a multi-threaded Python web scraper that lost results. Its explanation rested on one claim: `list.append()` in Python is not atomic in all scenarios, so simultaneous calls from several threads can interleave and one append can overwrite another.

The fixed `WebScraper` that Claude Sonnet 4.6 wrote keeps the worker method away from shared state. `fetch_url()` changes nothing on the instance and reports its outcome as a dict:

```python
def fetch_url(self, url: str) -> Dict[str, Any]:
    try:
        response = requests.get(url, timeout=5)
        response.raise_for_status()
        return {
            "url": url,
            "status": response.status_code,
            "content_length": len(response.content),
        }
    except requests.exceptions.RequestException as e:
        return {"url": url, "error": str(e)}
```

A successful fetch yields the keys `url`, `status` and `content_length`. A caught `requests.exceptions.RequestException` yields `url` and `error`. The calling method, `scrape_urls()`, tells the two shapes apart with the test `"error" in result`.

Storing those dicts is the remaining design question, and the review listed three answers: a thread lock, thread-safe collections, or collecting the results from futures in the main thread. The second answer swaps the lists for queues:

```python
from queue import Queue

# in __init__
self.results = Queue()
self.failed_urls = Queue()

# in the scrape_urls() loop
if "error" in result:
    self.failed_urls.put(result["url"])
else:
    self.results.put(result)

# at the end of scrape_urls()
return list(self.results.queue)
```

Items enter through `.put()`, and the final line converts the queue to a list for the caller. Claude Sonnet 4.6 offered this version as Option 2, but it recommended the third answer, main-thread collection, as the best and cleanest.